A moving-quote comparison service is writing the code that reports back after each thing Claude does on removal companies' sites. The developer wants a simple lookup of what kind of content each action must return.

The member tools of the Claude API's browser use tool (`browser_toolset_20260801`) sort into three groups:

- `screenshot` and `zoom` are the only members that require an `image` block.
- `new_tab`, `list_tabs`, `switch_tab` and `close_tab`, the tab-management members, return exactly one `browser_state` block, with no text or image.
- Every other member returns a `text` block, holding either the member's output or a short acknowledgment such as `Clicked element ref_2.`

So clicking "Get quote" yields a line of text, opening a second mover's site with `new_tab` yields a lone `browser_state` block, and magnifying the price table with `zoom` yields an image.